**We use Claude on GitHub pull requests. How much of that does our Inference hooks endpoint inspect?**

Two pull request features make model calls that never reach your Claude Enterprise organization's AI security server. Claude Approvals (beta) evaluates GitHub pull requests, including runs of the custom classifiers your repositories define, and the pull request content, classifier prompts and tool calls in those calls aren't sent to your endpoint. Code Review (research preview) runs reviews on pull requests outside Inference hooks too.

A local review is treated differently. When a developer runs `/code-review` in Claude Code, that review is governed, so its inference requests go to your server for an allow or deny verdict.